Standard, then average, then last purchase price: that is the order in which costs are read from a plant's ERP when nobody has said which cost fields to use. Every figure is reported with the name of the field it came from, and a field whose value equals the sell price is never accepted as a cost. The order applies to `quote-build`, `supplier-quote-request` and `daily-production-report` in the Claude for Manufacturing plugin whenever the ERP scope setting for cost fields is missing.